**Q: I assumed Zoom's classic `account:write:admin` scope lists everything `account:read:admin` does, plus updates. So it covers fetching trusted domains too, right?**

No. In the classic OAuth scopes reference from the Zoom plugin in Anthropic's knowledge-work-plugins repository, "Get account's managed domains" and "Get account's trusted domains" are listed under `account:master` and `account:read:admin`, but not under `account:write:admin`. The write scope's list is therefore not a superset of the read scope's list.

The write scope does share APIs with `account:master` elsewhere. "Update the account owner", "Upload virtual background files" and "Delete virtual background files" each appear under both `account:master` and `account:write:admin`.